The designer at a two-person startup has finished the screens for a booking site in Figma. Her co-founder, Luis, is facing days of measuring spacing, copying colors and rebuilding each screen by hand in code. He has tried describing the layouts to an AI coding tool in words, but the descriptions lose detail.

Claude Code together with the Model Context Protocol (MCP) fits this job. MCP is an open-source standard for connecting AI applications to external systems, and one thing it can enable is Claude Code generating an entire web app using a Figma design. Figma is the external system here, and Claude Code is the AI application. Luis would connect the two through MCP and ask Claude Code to generate the booking web app using the design, so that the design itself serves as the input in place of his written descriptions.